Fatima maintains an internal developer tool that loads the list of Claude models at startup. Some colleagues see it fail with HTTP status 400, and her handler prints the same vague "bad request" text every time. She wants to know which named failures deserve their own branch.

The Claude API's List Models endpoint, `GET /v1/models`, has two error codes specific to it:

- `claude_code_key_creator_not_member`, with HTTP status 400
- `organization_on_hold`, with HTTP status 400

Since both share status 400, the status alone can't tell them apart. The code itself arrives as the value of `error.details.error_code` in the response body, so her handler should read that field and show which code came back.

These two aren't the only possible failures. Like any Claude API method, List Models can also return the general HTTP errors, so Fatima keeps a fallback branch for everything else.